**`HKCU\SOFTWARE\Policies\ClaudeCode`**

`HKCU\SOFTWARE\Policies\ClaudeCode` is a Windows user registry key that Claude Code reads as a source of managed settings (organization policy). It exists only on Windows and has the lowest priority of the four managed settings sources. Because the key can be written without elevation, administrators should regard it as a convenience default and should not rely on it as an enforcement channel.